**Q: If I uninstall one of the Claude Science plugins, do I lose PubMed along with it? I'd like to trim my plugin list but still use that one.**

You can keep it. When you remove a Claude Science plugin, you choose which of its connectors to remove too. A connector lets Claude use an outside service, and PubMed is one of the connectors that some of these plugins list, along with bioRxiv, Clinical Trials (for ClinicalTrials.gov), and ChEMBL.

Claude can still use any connector you decide to keep after the plugin is gone. So remove the plugin, leave PubMed out of the connectors you remove, and it remains usable by Claude.